**Q: trade-study-report: order of operations?**

The quick start for this Claude for Manufacturing skill runs as follows. It loads the matrix of criteria, weights, options and scores and checks it: the weights must sum to 100, and any option not scored against a criterion is reported as a gap, never imputed. Next it computes weighted totals and ranks the options. The sensitivity analysis follows and is always run. Constraint compliance is then checked separately, with a violation disqualifying the option. After that comes the memo, covering the recommendation, the reasoning, what was ruled out and the risks. The last step produces a scored comparison table in reviewable form.